# Migration case study: a ticket router that ran without thinking

A support team routed incoming tickets with Claude Opus 5 through the Messages API. To save tokens, its Python code turned thinking off, and it used `tool_choice` to force a call to a routing tool. The thinking-related part of the request looked like this:

```python
client.messages.create(
    model="claude-opus-5",
    max_tokens=16000,
    thinking={"type": "disabled"},
    messages=[{"role": "user", "content": "..."}],
)
```

Swapping the model ID to `claude-opus-5-6` produced a 400 error:

```text
"thinking.type.disabled" is not supported for this model. Use "thinking.type.adaptive" and to minimize thinking, set "output_config.effort" to "low".
```

Claude Opus 5.6 has no off switch for thinking. The same break affects code coming from Claude Opus 4.8, 4.7, 4.6, 4.5, 4.1 and Claude Sonnet 5.

The team still wanted short deliberation, so it deleted `thinking` and used effort, the setting that governs how much Claude Opus 5.6 thinks. Of the five levels (`low`, `medium`, `high`, `xhigh` and `max`), `medium` applies by default, so the team set `low` explicitly:

```python
client.messages.create(
    model="claude-opus-5-6",
    max_tokens=16000,
    output_config={"effort": "low"},
    messages=[{"role": "user", "content": "..."}],
)
```

Keeping `thinking` with the type `"adaptive"` would also have been valid.

The forced tool call needed a separate change. Claude Opus 5.6 takes two `tool_choice` types, `auto` and `none`, and any other type can return a 400 error. The team left `tool_choice` at its default, `auto`, and wrote into the prompt that the model should call the routing tool for each ticket. Asking in the prompt is how a Claude Opus 5.6 request gets a tool call.